**I mostly fix docs and tweak existing code rather than write new features. Would that sort of thing still count as a contribution under the CLA for Anthropic's Terraform project?**

Yes, provided it is your original work of authorship and you submit it intentionally. The Anthropic Terraform project's Individual Contributor License Agreement (CLA) v2.2 defines a "Contribution" as any original work of authorship, including modifications or additions to an existing work. It must be intentionally submitted to Anthropic, PBC for inclusion in, or documentation of, any of the products that Anthropic owns or manages. The agreement calls those products the "Work". Changes to existing code and documentation both fit within that definition.